**Q: Checking myself here: in Anthropic's litigation-legal plugin, the trespass to chattels template requires actual damage, not just interference, yes?**

That's right. Actual damage is the third of three baseline elements in the claim-chart skill's template, and it is described as dispossession, impairment of condition, or deprivation of use. The first element is the plaintiff's possessory interest in the chattel, and the second is the defendant's intentional interference with the plaintiff's use or possession. The template takes this baseline from Restatement (Second) of Torts §§ 217 and 218. Because the plugin's templates are a baseline rather than the controlling law, your jurisdiction's pattern jury instruction or governing statute decides the final list.